Signing out, returning to the AWS Console, and reauthenticating with the IAM role for the other organization's AWS account is the procedure for viewing a second Claude Platform on AWS organization at `platform.claude.com`. The steps repeat each time you change organizations, in either direction. They are needed because the Claude Console doesn't support organization switching for Claude Platform on AWS.